# How the Zoom Windows SDK Delivers Callbacks

The Zoom plugin, a partner-built Claude plugin in Anthropic's knowledge-work-plugins repository, includes a troubleshooting guide on the Windows message loop as part of its Meeting SDK skill. The guide's central point is that the Zoom Windows SDK dispatches callbacks through the Windows message pump, the loop in which an application retrieves messages from its queue and dispatches them. When an application leaves Windows messages unprocessed, the SDK's callbacks are queued but never delivered.

The guide traces this to the SDK's use of COM/Windows messaging for asynchronous operations. A response from Zoom servers arrives on an SDK thread, which posts a Windows message to the application's message queue. The application has to process that message with `GetMessage()` or `PeekMessage()`, and the callback function is invoked only once the message is dispatched.

Authentication is the guide's opening example of the failure. The application calls `SDKAuth`, waits for a callback that never executes, and gives up:

```
[AUTH] Calling SDKAuth...
[AUTH] Waiting for callback...
[Still waiting after 30 seconds...]
ERROR: Authentication timeout
```

The chain behind this log is short: messages queue up, nothing dispatches them, the callback never fires, and the wait ends in a timeout.

The requirement extends beyond authentication. Whenever an application waits for an SDK callback, it must be processing Windows messages. The guide names `onAuthenticationReturn()`, `onMeetingStatusChanged()` and `onRawDataFrameReceived()`, and adds that the rule covers any other SDK callback as well.